A municipal library's cataloging agent is due to move to Claude Fable 5.2 next month, and its maintainer has a long, unordered list of ideas: rewrite the system prompt, trim old notes, try different settings. She needs to know what comes first.

The recommended migration to Claude Fable 5.2 runs in four steps. First, sweep effort, the setting that controls how much the model thinks: set `effort` to `high` explicitly, then run evals at `medium` and `xhigh`. Second, read every system prompt, skill, agent file, memory file, note and piece of harness text being carried over, and remove or test practices designed for earlier models. Third, run the longest agentic tasks and write down problem behaviors, such as stopping early or going quiet. Fourth, apply a fix for each observed behavior one at a time, measuring its effect and token cost on the library's own tasks.